`Use inherited setting` is a link under a scope's enable switch in the Claude Tag admin settings, where a workspace or channel in Slack is a scope with another scope above it. The link makes the scope follow the one above again. Setting the scope's `Claude Tag version` under `Advanced` back to `Inherit` while its switch is on does the same. Until an admin sets the switch directly, a byline there reading "Inherited: On" or "Inherited: Off" shows the value that the scope above passes down.